A sports statistics site has a spike of agent jobs on match days, and a developer wants a pause switch: stop new jobs from using one container setup for an afternoon, let the running ones finish, and turn it back on in the evening.

Claude Managed Agents has an operation that does the first two things but not the third. `POST /v1/environments/{id}/archive` archives an environment, the template that agent containers are started from, and makes it read-only. Sessions that already exist carry on, and new sessions cannot reference it.

Archiving is a terminal state, however, and there is no unarchive. Used as a pause switch, it would take the environment out of service for new sessions permanently. The developer should hold back new jobs in the site's own code and save the archive call for the day the environment is retired for good.